For an MCP server's spans to show up inside your OpenTelemetry trace, under the Anthropic SDK's tool span, the server has to receive the trace context and read it. The Anthropic SDK makes its tool span current while it calls the MCP tool, and the MCP client library may pass the context along. Go, Java, PHP, Ruby, and TypeScript MCP SDKs won't do that by themselves. C#'s `ModelContextProtocol` package does, as does Python's `mcp` package starting at version 2.0, and both carry the context in `_meta`.